A gardener notices that Claude answers some of his questions straight away but runs a search before answering others. He never asked it to search and wonders whether he triggered something by accident.

He is watching agentic context at work. The term refers to context that Claude itself decides to get before answering. Claude could reply from parametric memory, the knowledge stored in the model's weights during training, or from the context already in the conversation. It can also reach outside both, for example by using a search tool.

Claude makes this choice on every turn, which is why one question gets a direct reply and the next one prompts a lookup within the same conversation. If he wants to influence the choice, the effort setting partly determines how readily Claude goes looking, with higher effort making a search more likely.